**Deciding which of two widget copies is newer**

Two copies of an MCP App widget in a Claude conversation are ranked by the server timestamp `createdAt`, which the widget keeps as `orderKey`, and the later one wins. Equal timestamps pass the decision to `seq`, the server's monotonic counter, provided neither copy lacks it and the two numbers are unequal. Otherwise the instance IDs are compared as strings, so the outcome is still deterministic. The supersession pattern puts this three-level ordering in a TypeScript function called `isYounger`:

```ts
function isYounger(other: { orderKey: number; seq?: number; instanceId: string }) {
  if (other.orderKey !== orderKey) return other.orderKey > orderKey!;
  if (other.seq != null && seq != null && other.seq !== seq) return other.seq > seq;
  return String(other.instanceId) > String(instanceId);
}
```